# Textbook passage: what happens to prompts and outputs on Claude Platform on AWS

Content sent to Claude Platform on AWS, the Anthropic-operated Claude API platform billed through AWS Marketplace, raises three questions: who handles it, where, and for how long.

**Who.** Inference inputs and outputs have Anthropic as their data processor, and customers are subject to Anthropic's data use terms. AWS's role under the marketplace model is to process billing and identity metadata.

**Where.** Anthropic uses AWS infrastructure to process API requests, run model inference and store workspace content such as prompts, outputs, files, Skills and batches. Older workspaces are an exception. If a workspace was created before September 18, 2026, 00:00 UTC, Anthropic might process its requests, store its data and run its inference outside AWS. For old and new workspaces alike, subservices might change without notice. A developer who wants inference pinned to a specific geography sets the `inference_geo` parameter, which is supplied with each request.

**How long.** The retention policy is the one that applies to the first-party Claude API. Zero Data Retention (ZDR) is available on request, and the organization's Anthropic account representative enables it. Having ZDR does not guarantee that every model falls under it. A group called Covered Models, which includes Claude Opus 5.6, requires 30-day data retention unless the organization qualifies to use those models under ZDR.

The account representative is also the person who can say whether the organization qualifies. When it does not, two paths remain: keep the workloads that need ZDR on a model that lacks the 30-day requirement, or look into the other ways to use a Covered Model.